Who answers for a weak container image, an open firewall or a leftover memory file when Claude Managed Agents (beta) executes tools in a sandbox you host? You do. Your duties also extend to credentials, workload isolation, tool permissions and log retention. Anthropic, for its part, protects session and work queue integrity, keeps tenants isolated from one another, and minimizes agent context, and it does so in all environments, self-hosted or not. This division of duties is called the shared responsibility model for self-hosted sandbox environments.